An AWS administrator at a language-learning company is asked to let the curriculum developers call Claude through their corporate logins, but only the models the team has approved. A spreadsheet of permitted models enforces nothing.

An IAM assumed role for Claude in Amazon Bedrock (`bedrock-mantle`) puts the restriction into AWS itself. The administrator creates an IAM role scoped to the chosen Claude models and writes two policies for it.

The trust policy names the identity provider, which can be SAML, OIDC or AWS Identity Center. The permissions policy grants the action `bedrock-mantle:CreateInference`, and grants it only on the ARNs (AWS resource identifiers) of the allowed models.

With the role in place, a curriculum developer logs in through the identity provider, assumes the role and receives temporary credentials from AWS STS for signing requests. Each session runs for a maximum of 12 hours.